**`multiagent` block types decide the advisor payload**

The `multiagent` block of a retrieved Claude Managed Agents (beta) agent has a type, and that type determines how to change the model of the advisor, the second model the agent consults. For `multiagent_20261001`, send only the block's `type` and its `advisor` setting; the agent keeps the rest. For `coordinator`, send the whole block as retrieved with the advisor's new model in it, because every setting you omit takes its default. C# and Go spell the names `Multiagent` and `Advisor`.